**No Grants page in my Claude organization settings, and no Grants section on a role's Models tab either. Where did they go?**

Start with your plan: the Grants page and the Grants section in a role's Models tab are only available on Claude Enterprise plans. On Enterprise, there are two possible causes. Your organization may not have a grant yet, since grants show up only after Anthropic issues one. Alternatively, your role can't view it.

Contact an Owner of your organization or your Anthropic account team. A grant is what Anthropic issues after approving an application to a verification program, so if you haven't applied, see which programs are available in Anthropic's Verification Portal.